**devexpress-xaf-appearance**

`devexpress-xaf-appearance` is a skill in Dx Xaf, a Claude marketplace plugin for DevExpress XAF (eXpressApp Framework). Its subject is the XAF Conditional Appearance module, which provides dynamic UI styling. The skill covers `AppearanceAttribute`, used for controlling `FontColor`, `BackColor`, `FontStyle`, `Enabled`, and `Visibility` on UI elements, and it also covers `AppearanceItemType`.